The Claude Desktop version matters for model access in Claude for Government, because some models need a newer version of the app. Two signs point to this: an error says that a newer version is needed, or you are missing a model that a colleague on the same seat tier has. A seat tier is the organization-assigned tier that sets your model list. In either case, update Claude Desktop or ask your IT administrator to update it.